**Two elements sharing one key in a Claude Code mod's tree**

Suppose a Claude Code mod draws two input fields and gives both the key `size`. Elements of the same kind can't share a `key` within the tree that the mod's `ui.render` hook returns, so Claude Code answers with `Input "size" is drawn twice; each takes its own key`. The first word tells you which element kind collided, and the quoted value is the repeated key. Assigning a distinct `key` to each element removes the error.